Allo's tool list on the Claude marketplace includes three summary template tools and three agent tools. Allo is a plugin for SMS, call transcripts and CRM management from Claude, and the six names are:

```
allo_create_summary_template
allo_get_summary_template
allo_delete_summary_template
allo_get_agent
allo_add_agent_knowledge_website
allo_delete_agent_knowledge
```

The summary template names use the verbs create, get and delete, while the agent names use get, add and delete.